MCP tunnels exist to solve a reachability problem. MCP stands for Model Context Protocol, and a private MCP server is one that Claude cannot get to on its own. The server for an internal knowledge base is a typical case: you want Claude to search the content, but the server lives inside your private network. Setting up a tunnel gives Claude a path to it. The feature is available in Claude Enterprise, while Claude Platform offers it as a research preview.